An IT administrator at a logistics firm has reviewed a popular Claude Code plugin and placed a checked copy in the plugin marketplace that his company runs. Dozens of developers already use the original, and he dreads asking each of them to uninstall it, install the copy, and re-enter their options.

The `pluginRedirects` managed setting, added in Claude Code 2.1.352, is meant for this job. It lets an organization move its users from a plugin to a vetted copy in a marketplace that the organization manages. The move keeps two things: whether the plugin was enabled, and its non-secret options. A developer who had the plugin turned on therefore has the vetted copy turned on, with the same non-secret options. The changelog promises to keep only the non-secret ones.